Asked to evaluate identity vendors for his firm, a consultant named Olumide wants to see which tools in each product deal with rules and requirements. For the Didit plugin in the Claude marketplace, the tool names answer this. The Didit MCP server, which gives Claude access to Didit's identity and fraud tools over natural language, has five compliance tools listed:

```
didit_compliance_check_workflow
didit_compliance_generate_workflow
didit_compliance_interview_next
didit_compliance_profile_set
didit_compliance_requirements
```

Each begins with `didit_compliance_`. Two of them have "workflow" in the name, `didit_compliance_check_workflow` and `didit_compliance_generate_workflow`. The remaining three refer to an interview, a profile and requirements. Olumide can copy these five names into the Didit column of his comparison.